Tired of a cluttered file listing, a backend developer at a pet-sitting marketplace drafts a one-off script to clear out what look like orphaned files. The Amazon S3 bucket is still in use by the workspace that runs the company's Claude support assistant.

The script shouldn't run. With customer-owned storage for Enterprise Frontier Safeguards (EFS, beta) on Claude Platform, the objects that Anthropic writes are meant to be left as they are. While a workspace uses the bucket, that covers the leftover objects under `slab/`, `slab-manifest/`, and `media/` that no lifecycle rule removes.

A team that can't keep those objects should contact its Anthropic account team. One exception exists: when deleting the storage destination, objects still under `slab/` or `media/` a few days after the last data's retention period ends are deleted by the team itself, without a version ID.